Code in the email-agent demo (Anthropic's claude-agent-sdk-demos repository, TypeScript) sometimes needs a list of the loaded listener scripts and sometimes needs one listener's handler. For the list, which contains only `ListenerConfig` objects, `ListenersManager` provides `getAllListeners()`. For a single entry with both its config and its handler, a `ListenerModule`, it provides `getListener(id)`; an ID that isn't loaded yields `undefined`.

```typescript
const configs = listenersManager.getAllListeners();
const tracker = listenersManager.getListener("package_tracking");
```